Jasper is a plugin listed in the Claude Marketplace on claude.com, at https://claude.com/marketplace/plugins/jasper. Its tagline reads "Keep every Claude session on-brand." The listing carries an "Add to Claude" link and describes the plugin as a way to bring a company's brand, knowledge and guardrails from Jasper into Claude, so that outputs match the brand and are grounded in the business.